**Q: My firm isn't a Trepp customer, so I assume there's no way for us to get TreppMCP for Claude. Is that right?**

No, there is a route for you. People who are not Trepp clients can request access to TreppMCP at https://www.trepp.com/request-more-info-on-treppmcp-claude, a link given on the connector's Claude marketplace listing. TreppMCP is Trepp's connector for bringing its data, analytics and market intelligence into AI workflows. In Trepp's words, it brings "four decades of trusted commercial real estate and structured finance intelligence to your AI." That description of the history and the trust behind the data is Trepp's own.